# Upgrade checklist: Claude Code versions on self-hosted runners

Use this checklist when updating runners in a Claude Code self-hosted environment (public beta on Team and Enterprise plans). A runner seeds each cloud session's config directory, `CLAUDE_CONFIG_DIR`, from its host config directory, `~/.claude` by default. Two version thresholds affect what reaches a session.

## Moving to v2.1.339 or later

From this version, a Kubernetes ConfigMap or Secret on Linux can seed sessions when it is mounted read-only at the host config directory, or at or below a Claude Code folder there such as `hooks/` or `skills/`. Existing mounts are affected, so work through these items before updating:

- [ ] List every ConfigMap and Secret mounted at or below the host config directory.
- [ ] Read the contents. Once updated, sessions use the settings, rules, hooks and `env` in the volume.
- [ ] Remove credentials from the volume, because sessions can read its files.
- [ ] Find any wrapper script or hook that copies or links files from the volume into a session's `CLAUDE_CONFIG_DIR`, and change it to add only the files that are missing there.

## Relying on `--trust-workspace false`

Outside a thread in a project, each repository's `.claude/settings.json` can supply the `enabledPlugins` and `extraKnownMarketplaces` keys. This runner command makes Claude Code skip both:

```bash
claude self-hosted-runner --environment-secret-file /etc/claude/environment-secret --base-dir '<writable-dir>' --trust-workspace false
```

- [ ] Confirm that Claude Code is v2.1.323 or later, which skipping `enabledPlugins` requires.